Devon works the help desk at an architecture firm. A designer has opened a ticket asking what she is allowed to do in Claude, and her manager wants the whole design team's access changed by Friday. Devon assumes both jobs mean going through people one by one.

Claude Enterprise uses role-based access control (RBAC), which has three parts. Members are the people, groups are named sets of members, and roles are sets of permissions attached to a group. Access is set by role, not member by member, and every member on a custom role gets what the roles on their groups grant. To answer the ticket, the administrator reviews the roles on the designer's groups. To meet the manager's request, the administrator changes the role on the design team's group, and every member of that group changes at once.